**Q: Can a mild adverse event really be a serious one? I believe the clinical-trial-protocol skill allows that.**

It can, and Anthropic's clinical-trial-protocol skill stresses the point: "Severity (Grade) ≠ Seriousness (SAE)." Severity is the CTCAE v5.0 (Common Terminology Criteria for Adverse Events) grade, from Grade 1 (mild) to Grade 5 (death). Seriousness depends on whether the event meets any one criterion for a serious adverse event (SAE), and new or prolonged hospitalization is one of those criteria. The skill's own example is a Grade 1 reaction that requires hospitalization: it sits at the lowest severity grade, yet it is an SAE.